A code and a tracked link go to each affiliate who has been approved, and the way in is a public page where anyone can apply. Affiliates in this arrangement earn commission on sales, whereas creator campaigns pay for posts. That is how the Claude marketplace listing for the Hermoso Creators & Affiliates plugin describes a Hermoso affiliate program.